**Step 1 of `FlexibleOrchestrator.process()` in the Claude Cookbook**

`FlexibleOrchestrator.process(task, context)` is the main method of the Python orchestrator-workers recipe in the Claude Cookbook, published December 19, 2024. Its first step fills the orchestrator prompt template with the task and any context values, then makes a single call to the orchestrator model.

```python
orchestrator_input = self._format_prompt(self.orchestrator_prompt, task=task, **context)
orchestrator_response = llm_call(orchestrator_input, model=self.model)
```

Here `_format_prompt` runs `template.format(**kwargs)` on the template, and `llm_call` is the recipe's helper that sends a prompt to Claude and returns the text response. The model defaults to `claude-sonnet-5-5`.